**Q: I've got a `Message` back from Claude in Java, but `content()` isn't a string. How do I print just the words?**

A `Message` in the Anthropic Java SDK carries its reply as content blocks, so you stream over them and keep the ones that hold text:

```java
Message response = client.messages().create(params);
response.content().stream()
    .flatMap(block -> block.text().stream())
    .forEach(textBlock -> System.out.println(textBlock.text()));
```

In this snippet, `client` is your `AnthropicClient`, `params` is a built `MessageCreateParams`, and `Message` comes from `com.anthropic.models.messages`. The `flatMap` step filters the stream down to text blocks. Notice that `text()` appears twice: the first call gets the text block from a content block, and the second gets the text that is printed.